A librarian is helping set up an automated check of the online catalogue. The search box already has the cursor in it, and the next step is to enter a book title exactly as written.

The browser toolset in the Claude beta Messages API handles this with the `type` action, which types a literal string at the current focus. Its input, `BetaBrowserTypeInput`, has two fields: `text`, a string holding the text to type, and an optional `tab_id`, which names the tab to act on and defaults to the active tab when omitted.

```json
{"text": "Middlemarch"}
```

The input has no target field, so the characters go wherever focus currently is, here the search box. Since the string is typed literally, pressing a named key such as "Return" to submit the search belongs to the separate `key` action.